**The web search capability setting and Claude Tag**

The web search capability setting, found in an organization's claude.ai admin settings, governs claude.ai chat. Its reach stops there. Claude Tag sessions in Slack are outside it, and that holds for sessions in channels and for sessions in direct messages (DMs) alike. Changing the setting therefore alters what happens in claude.ai chat without controlling whether Claude Tag searches the web.